The `cold-start-interview` skill of the ip-legal plugin in Anthropic's claude-for-legal repository adapts its approval questions for government, legal aid and clinic users. Legal aid and clinic users are routed toward supervision-model questions: who supervises, and when does a matter go up to the supervising attorney? Government users get questions adapted to the approval chain inside their agency or office. Users in the government / legal aid / clinic setting are also asked about any restrictions on their practice.